**Could `end_turn` arrive before the agent has seen the workflow's outcome?** *I want to email users when their Claude Managed Agents (beta) job finishes, and I'm worried about a race after a dynamic workflow run ends.*

No. When a run ends, the server sends the agent an ending notice, and the session emits no `session.status_idle` with `stop_reason` `end_turn` until the agent has read it. Send your email at the first such idle with no run open, meaning every `workflow_run.created` has a matching `workflow_run.status_ended`.

Keep two cautions in mind. An idle that your own request causes, such as an interrupt, doesn't count. The agent can also start another run during its turn on the notice, so check for open runs again when the idle arrives.